Gradial is an AI-native platform that executes the operational work between a marketing brief and a live campaign for enterprise teams. Anthropic's customer case study on the company, "Gradial scales enterprise marketing execution with Claude Opus 4.7," reported that Gradial was expanding Claude's role across its execution stack. Three areas were singled out: campaign execution, cross-channel content optimization, and Generative Engine Optimization, the work of structuring web content for human visitors and for the AI models that reference it.